Lucía maintains an internal tool that generates minimal Roles, and its default for pods is `get` and `list` only. She is adding an entry for `cma-dispatcher`, which polls a CMA environment's work queue and hands each session's work item to its own sandbox pod. She asks whether the default is sufficient.

It lacks one verb. The dispatcher uses `watch` on `pods` to see when a sandbox pod's `worker` container exits. The claim path's (`-claim-mode sandbox_claim`) namespaced Role lists get, list and watch on `pods` in the core (`""`) API group, so her entry needs all three.

The verb also matters after a restart. If the pod that received a claim's last recorded handoff is still running, the dispatcher watches that pod, and if its worker has already exited, the sandbox is suspended. The preflight RBAC check tests each required verb with SubjectAccessReviews.